**Reading an error's code, message and details in Go**

Go code that inspects a failure from anthropic-sdk-go by its message, its error code or its details relies on the release dated 2026-11-04. It put `Message`, `ErrorCode` and `Details` on `Error`, supplied `ErrorCode` constants, and introduced error details types together with new values for the error type. Listing workspaces with the `ids` filter became possible at the same time. All of this came in Anthropic Go SDK version 2.6.0.